A startup check in an interactive-fiction authoring tool rejected `claude-fable-5-2` with "file editing unsupported." The check came from a hand-written allowlist that matched only model names containing opus, sonnet or haiku.

The allowlist was too narrow. Claude Platform's text editor tool (`str_replace_based_edit_tool`), which lets Claude view, create and edit text files such as story chapters, is also supported by models in the Fable and Mythos families. The Fable models are `claude-fable-5-2`, `claude-fable-5-1` and `claude-fable-5`. The Mythos models are `claude-mythos-5-2`, `claude-mythos-5-1`, `claude-mythos-5` and `claude-mythos-preview`.

The developer adds those seven exact IDs to the allowlist. A Messages API request then names one of them in `model` and includes `{"type": "text_editor_20250728", "name": "str_replace_based_edit_tool"}` in `tools`. The authoring tool's own code runs the file commands, because the tool is client-side.